**We provide zero data retention to some of our end customers. Could I link our cloud accounts to Anthropic today and sort out which traffic qualifies afterward?**

Hold off, because that planning comes first. A company that offers its end customers zero data retention (ZDR) should contact its Anthropic account team before linking, and should plan how to separate eligible traffic before it links any cloud account in the Verification Portal.

If the ZDR for your end customers is on Amazon Bedrock, the standard portal steps don't apply either, and the link is started from AWS. A linked cloud account is also something you can't unlink yourself.